Jeff Simon is the T-Mobile executive quoted in Anthropic's December 17, 2026 article "How T-Mobile uses Claude to reimagine the customer experience," which identified him as Executive Vice President and Chief Information Officer. On the company's use of Claude, he said: "One of the most exciting ways that we're using Claude is to deliver new value propositions to our customers faster and easier than ever before."